**Q: I'm new to the Anthropic Terraform provider. Is there a way to see which skills exist from inside my configuration?**

Yes. The `anthropic_beta_skills` data source lists skills and returns them in an attribute called `items`. That attribute is a list of objects, one per skill, and it is read-only: Terraform fills it in, and you reference it elsewhere in your configuration.

```hcl
data "anthropic_beta_skills" "all" {}

output "skills" {
  value = data.anthropic_beta_skills.all.items
}
```

The provider's address is `anthropics/anthropic`. It is public beta software, and Anthropic warns that continued development may bring breaking changes that require updates to your configuration.